**The fork method and its first request**

In the Claude SDKs, `thread.fork()` belongs to the helper for message threads (beta, header `message-threads-2026-08-12`), a feature in which the API briefly stores a conversation so that later requests carry only new messages. The method copies the conversation, fields and request options locally, with no API call. The copy's first turn uploads the full conversation in a new create request, and the two threads no longer affect each other. The copy always contains every turn, so an earlier response can't be the branch point.

```text
C#, Go:  thread.Fork()
PHP:     $thread->fork()
Ruby:    thread.fork
Others:  thread.fork()
```